**How to plan a viewer for Compliance API session transcripts**

A viewer that renders transcripts from the Claude Compliance API should be built around what the transcripts hold. Local sessions run on users' machines, and remote sessions run in the cloud.

1. **State the data scope on the landing screen.** Session transcript endpoints, like the endpoints for chats, files, projects, and project attachments, serve Claude Enterprise data only. The Activity Feed is broader and reports administrative and resource events organization-wide.

2. **Design for three kinds of content.** Transcripts of both session types carry user prompts, assistant responses, and tool activity only. Skip panels for thinking blocks, images or other binary content, tool definitions, and MCP server configuration, because none of these is returned.

3. **Account for stand-ins in local transcripts.** Where binary content was omitted, a local transcript shows a placeholder `text` block. A marker message takes the place of the system prompt. Tell readers that both are substitutes, so they are not mistaken for words a user or Claude wrote.

4. **Leave out citation rendering for local sessions.** Citation metadata on `text` blocks is not part of local transcripts.

5. **Explain an empty session list.** Local sessions under zero data retention are not included. If the organization has HIPAA readiness enabled, the local sessions of products other than Cowork and Claude Code are not included either.

6. **Avoid presenting a transcript as a device log.** Activity on the machine that is never sent to Anthropic, such as local files that Claude did not read, does not appear.